**After opting in to event deltas, how do I work out which event a fragment of content belongs to?**

Use the IDs. Claude Managed Agents (beta) has two event delta types, emitted on stream connections that opt in with `event_deltas`. The first, `event_start`, announces that a previewed event has started generating, and it carries that upcoming event's `type` and `id` (`Type` and `ID` in C# and Go). The second, `event_delta`, carries incremental content and names its previewed event with `event_id`, which is `eventId` in Java, `eventID` in PHP, and `EventID` in C# and Go.

Both types exist only on the stream and are never persisted. They are also the exception to the `{domain}.{action}` naming that persisted event types follow.